A solo developer is building a recipe app whose code expects every model reply to carry the same fields in the same arrangement. Now and then a reply arrives in a different shape, and the screen that displays it breaks. He wants a way to fix the shape in advance.

Structured outputs, a feature of the Claude Developer Platform, addresses this. According to Anthropic, it ensures that API responses always match what the developer has specified, which can be a JSON schema or a tool definition. A JSON schema is a description of the structure that JSON data must have. He would describe the recipe structure as a schema and provide that definition in the API request. Anthropic introduced the feature on November 14, 2025, in public beta for Claude Sonnet 4.5 and Claude Opus 4.1.